**My understanding is that the Tabs connector for Claude has a tool tying credit memos to an invoice, not just generic get and list tools. Is that right?**

Yes. The Tabs MCP connector, which lets AI assistants like Claude query Tabs billing, revenue and contract data through the Model Context Protocol, includes `credit_memos_by_invoice` in addition to `credit_memos_get` and `credit_memos_list`. Credit memos therefore have three tools. Invoices and payments have two apiece: `invoices_get` and `invoices_list` for invoices, and `payments_get` and `payments_list` for payments. Counting all three groups, the connector lists seven tools for invoices, payments and credit memos.